**How do I define a specialist subagent in Claude Managed Agents? Is there a separate subagent endpoint?**

In a Managed Agents multiagent session (beta), a specialist is an ordinary agent. With the Python SDK you make it through `client.beta.agents.create`, passing its own `name`, `description`, `model`, `system` and `tools`. Order matters: create the specialist first, because the coordinator (the agent that delegates) lists it by `.id` in its `multiagent` roster.

```python
reviewer = client.beta.agents.create(
    name="Concurrency reviewer",
    description="Read-only reviewer for race conditions. Give it the changed file paths.",
    model="claude-sonnet-5-6",
    system="Review only the files you are pointed at.",
    tools=[{"type": "agent_toolset_20260401",
            "default_config": {"enabled": False, "permission_policy": {"type": "auto"}},
            "configs": [{"name": n, "enabled": True} for n in ("read", "glob", "grep")]}],
)
```

Afterwards, put `reviewer.id` in `predefined_agents` when you create the coordinator.